**The `schedule` body parameter of Update Deployment**

`schedule` is the body parameter of the beta Managed Agents Update Deployment endpoint (`POST /v1/deployments/{deployment_id}`) that sets a deployment's cron schedule. The example object has three fields, `expression`, `timezone` and `type`:

```json
{
  "schedule": {
    "expression": "0 9 * * 1-5",
    "timezone": "America/Los_Angeles",
    "type": "cron"
  }
}
```

This body is the same on Claude Platform on AWS and on Google Cloud (Anthropic managed). A supplied `schedule` fully replaces the previous one. Omitting the parameter preserves the current schedule, and sending null clears it, which reverts the deployment to manual-only.